`client.beta.dreams.list` returns the non-archived dreams in a workspace, newest first. Dreams are the research-preview Claude Managed Agents jobs that curate memory stores. A Python example prints each ID and status:

```python
for listed_dream in client.beta.dreams.list(limit=20):
    print(listed_dream.id, listed_dream.status)
```

Pagination uses `limit`, which defaults to 20 and has a maximum of 100, together with the `page` cursor. Setting `include_archived` to `true` adds archived dreams to the results.